**Decision guide: what a Keycloak administrator does after each change**

A Keycloak realm that accepts workload authorization grants from a self-hosted Claude Managed Agents deployment needs maintenance when roles, keys, claims, or agents change. In this realm, each agent and subagent has its own user, and each of the MCP server's scopes has a role.

**Did roles change?** Rerun the role removal test. For every role in turn, take just that role off the test agent's user, call a tool that requires it, and look for `did not accept` in the session's deployment log.

**Was there an upgrade?** Repeat all the tests for accepting grants. Pick a time when no agent is working, since every test change other than the role removal can stop any agent.

**Will an upgrade alter `sub` or `platform`?** Have the operator warn you beforehand. A new `sub` means updating the users' identity provider links, and a new `platform` means updating the client profile. Until you do, grants fail.

**Did the operator issue a new key set?** Act at once. Paste it into the identity provider's **Validating public key** field, and import it on the **Keys** tab of the deployment's client. Finish with **Save** on that client's **Settings** tab, because otherwise a removed key can remain usable.

**Must an agent stop?** Get the list of users from the operator and disable each one. Expect a token that was already issued to work for up to 5 more minutes. The exception is an MCP server that introspects the token each time.